**anthropic-java-aws 0.3.0: anything besides the new AWS client?**

Yes, one other feature shipped in it. Version 0.3.0 of anthropic-java-aws, the AWS module of the Anthropic Java SDK, came out on 2026-05-11 and improved client logging. The release notes filed that change under the client area with the short description "improve logging". It arrived alongside the release's other feature, the AWS client for Claude Platform on AWS, and those two items were the whole feature list for 0.3.0. If you move up from 0.2.0, released on 2026-04-09, the logging improvement is one of the changes that you pick up.